A scientist using Anthropic's bio-research plugin is asked to place a project along two lines: whether it perturbs a system, measures it or computes on it, and whether it is logic (for example, a novel use of existing measurement tools) or technology (building new tools or algorithms). That classification goes under "The Approach" in the Intuition Pumps skill's Problem Ideation Document. Potential impact, given as generality × learning or as technology development, belongs under a separate entry named "Why It Matters."